A fashion label's designer dropped a draft lookbook into a message in the spring collection's claude.ai project. When the draft was superseded, a developer removed the attachment from the project and marked the file as fully gone in the label's asset tracker. That entry may be wrong.

In the new projects experience, a file attached to a message is stored by the project as a copy of its own. The Compliance API, available to Claude Enterprise organizations, can remove that copy with Delete file, given the file's current ID, or remove the whole project with Delete project. Either call can leave the file that the designer originally uploaded.

The tracker should model two things, the upload and the project's copy, and mark only the copy as deleted. Export the attachment first if it must be kept.